**Adapting renewal commands to how you deployed the tunnel**

Suppose a Claude Enterprise MCP tunnel was deployed with Argo CD, Kustomize or `kubectl apply`, and a certificate renewal step gives nothing for that tool. Fall back to the Helm instructions at that point. Those commands assume the file `values.yaml` and the name `mcp-tunnel`, except where a step states something different. If your install has another install name, put it wherever `mcp-tunnel` appears in that install's steps and commands.